The tier scale for preserved-thinking causes has five levels: 0 Fine (not an edit), 1 Accidental, 2 Fixable, 3 Recurring and 4 Stop. It applies to Claude API harnesses on models like Claude Opus 5.5, where changing earlier content invalidates later `thinking` blocks. Assign every cause a tier before planning any work. Tiers 0 to 2 are one-time fixes. Tiers 3 and 4 recur on every conversation that reaches them, which makes them the ones to measure before deciding.